An engineering manager with forty developers wants to see how much each person uses Claude Code. Her plan was to have everyone set telemetry options by hand on their laptops and tag the data with their names.

Because the team signs in through Claude apps gateway, that per-machine OTEL configuration is unnecessary. Claude Code emits OpenTelemetry (OTLP) metrics, logs, and opt-in traces. In sessions signed in through `/login`, the CLI stamps every export with identity attributes from the authenticated identity provider: `user.id`, `user.email`, and `user.groups`. Usage therefore rolls up by developer.

Client telemetry is off by default. The gateway administrator turns it on by setting `telemetry.forward_to` together with `listen.public_url`, and each interactive client then shows a security approval dialog for the pushed settings.